**Q: New to this. How do I word my first message if I want Claude's help figuring out which parts of a task to hand to AI?**

Claude Academy's AI Fluency Framework Foundations course offers a sample opening message for its Delegation exercise:

```
Hi Claude, I'm preparing how to [insert task] and want to discuss with you what a delegation plan may look like for figuring out which parts I should delegate to an AI like you vs. not. Can you help me with this?
```

Replace `[insert task]` with something fairly small, such as drafting an email or outlining a presentation. The message names your task and asks Claude to discuss a delegation plan, meaning a division of the work between you and AI.